**Keeping a service running while history edits get fixed**

A team shipping on Claude Fable 5.2 discovers that its code rewrites earlier messages, and the repair is not ready. By default those requests fail the prefix check with a 400 error once thinking blocks are sent back. The team can temporarily have the API discard the mismatched blocks, accepting that output tokens may rise, and watch `input_transformations` for the drops. With the `thinking-binding-controls-2026-08-01` beta header, this means setting `prefix_mismatch_behavior` to `"drop_block"` in place of the default `"error"`.